**Following agent changes through Claude API webhooks**

An integration that tracks when agents are created, updated, archived or deleted has one Claude API beta webhook event type for each case, and archiving and deleting are reported under separate names. The agent involved is identified by `data.agent_id`, the ID of the agent that triggered the event. The values of `data.type` to match are `agent.created`, `agent.updated`, `agent.archived` and `agent.deleted`.